# Worked example: reading a remote session from the Compliance API

A call to List remote sessions (`GET /v1/compliance/apps/sessions/remote`) returns metadata for Cowork sessions in Anthropic-managed cloud environments. Here is a 200 response with one session:

```json
{
  "data": [
    {
      "id": "cse_01A0000000000000000000000",
      "organization_uuid": "00000000-0000-0000-0000-000000000000",
      "user": {
        "id": "user_01A0000000000000000000000",
        "email_address": "user@example.com"
      },
      "status": "active",
      "created_at": "2026-01-02T03:04:05.000000Z",
      "updated_at": "2026-01-02T03:04:05.000000Z",
      "product_surface": "cowork_remote",
      "claude_project_id": "claude_proj_01Nm7PqRsTuVwXyZaBcDeFgH",
      "scheduled_task_id": "trig_01A0000000000000000000000"
    }
  ],
  "next_page": "page_AAE..."
}
```

The prefixes here tell the identifiers apart: `cse_` marks the session, `user_` the user, `claude_proj_` the project, `trig_` the scheduled task and `page_` the pagination token. Only `organization_uuid` is an unprefixed UUID.

Because `user` is populated, a person owns this session. At most one of `user` and `agent_id` is set, so no agent ID applies, and a session owned by an automated agent would show `user` as null. Had this owner ceased to be a member of an organization the key may read, the `user` object would still be populated, with `email_address` null.

The `updated_at` value records when the session was last modified, in RFC 3339 format and in UTC, which the trailing `Z` indicates.

This session is bound to a project, and that affects a field not shown above. `tags`, the map from each tag key's text to its value's text for tags set on the session itself, is empty while a session is in a project. Emptiness is not proof of having no tags: the map is also empty when tags aren't served, and it can be empty under a customer-managed key or if the organization's data is kept for a limited time.